One run of a real-estate listing writer's test suite passed two more cases after a setting changed, and the developer is ready to call it a win. A gap that small can be chance: in Anthropic's tau2-bench retail measurements on earlier models, identical runs of a single starting configuration landed several tasks apart. The same risk applies when Claude Code searches for savings on the Claude API with the Claude API skill's `hillclimb` command:

```text
/claude-api hillclimb
```

Before the search makes its first change, the unchanged baseline should be run several times. The spread among those repeats becomes a noise bar for the adoption gate, the check that decides whether the search keeps a change. A held-out split of tasks that the search never reads is the other setting that makes its answer trustworthy.